A candidate who waited for direction, and whose examples blurred their own contribution with the team's, scores 1. Reliable follow-through on assigned work and early flagging of risks, without typically expanding scope independently, scores 3. Spotting a problem nobody asked them to solve, driving it to resolution and documenting learnings for the team scores 5. These are the example anchors for the Ownership & Accountability competency on the 1–5 interview rubric in the job-post-builder skill of Anthropic's small-business plugin.